**Denials that cover the outcome, and cache reuse after resume**

A denial is meant to apply to the outcome of an action and not just to the exact command that was denied, and Claude Code 2.1.281 improved its denial message so that Claude treats it that way. Resuming a session in a new process changed too, because the permission classifier can reuse the prompt cache it had earlier rather than rewrite it. Both improvements belong to auto mode.